**A subregistry shows my GitHub username and star count next to the server I published to the official MCP Registry, and it scanned my code. Can I demand they erase that?**

Under the Registry's Terms of Service, you agreed to that kind of processing when you published. Any Model Context Protocol (MCP) server metadata you publish may be made public, including personal data such as your GitHub username, domain name or details from the server description. Others may process that information. Subregistries adding GitHub star counts or running automated security scans on your code are the stated examples.

By publishing, you also waived rights that some jurisdictions give to access, rectify, erase, restrict or object to such processing.